Path traversal attacks are a risk when an application saves files produced by the Claude API's code execution tool to its own disk. Two habits address this. Send all downloaded files to a dedicated output directory, and sanitize every filename before the write happens. The sanitizing call is `path.basename()` in TypeScript, or `os.path.basename()` in Python.

```typescript
const safeName = path.basename(filename);
```